A junior developer named Hana has been asked to add live Zoom classes to a yoga studio's React Native app. She has a list of functions in front of her but no sense of what order things happen in, from opening the app to leaving a class.

The `zoom-meeting-sdk-react-native` skill, part of the partner-built Zoom plugin in Anthropic's repository anthropics/knowledge-work-plugins, gives the lifecycle of an embedded meeting in five stages:

```
init -> auth -> join/start -> in-meeting -> cleanup
```

Initialization comes first and authentication second. The third stage is either joining a meeting or starting one as host. The app is then in the meeting, and cleanup closes the sequence. Hana can read the details in the skill's Lifecycle Workflow document, `concepts/lifecycle-workflow.md`, which is the first entry in its Quick Links.